**Q: How do I see which hosts a Claude Tag Bundle allows or blocks?**

Call List Bundle Domains in the beta Claude Tag organization API. A Bundle Domain is an entry in a Bundle that allows or blocks requests in the sessions that can use that Bundle. The list endpoint returns the hosts the Bundle allows or blocks, ordered newest first by `created_at`:

```
GET /v1/organizations/claude_tag/bundles/{bundle_id}/domains
```

When you already have the identifier of one entry and want only that entry, use Get Bundle Domain, which returns a single Bundle Domain:

```
GET /v1/organizations/claude_tag/bundles/{bundle_id}/domains/{domain_id}
```

Fetching the Bundle itself with Get Bundle does not show its domains, because that call leaves out what the Bundle grants.